Marisol, a data engineer, asks Claude Code to tidy up a folder of pipeline outputs. One step stops, and the notice carries a broad label in square brackets: `[Destructive or Unwanted Actions]`. She wonders which component made that decision.

She is working in auto mode, where Claude Code skips routine permission prompts and routes tool calls through a classifier instead. Five bracketed names tell her that the server-side classifier blocked the call and cited a broad policy as its reason:

- `[Destructive or Unwanted Actions]`
- `[Sensitive Information Leakage]`
- `[Unauthorized Access]`
- `[Undermining Oversight]`
- `[Unsanctioned Communication]`

Her label is on that list, so she is looking at a policy denial. The name gives only a category. Her next step is to read the blocked call itself and decide whether she meant Claude to make it.